**Authenticating Claude Code as a service account**

A CI job or shell can run Claude Code against Claude Models on Google Cloud (Anthropic managed) with a service account key file rather than a Google account sign-in. The service account must hold the `roles/claude.user` IAM role on the project. Claude Code finds the key through an environment variable in the shell or job that launches it, with the file's path as the value. The variable to set is `GOOGLE_APPLICATION_CREDENTIALS`.